One key is all that the `thinking` object should contain when a Claude API request switches thinking off. For Claude Haiku 5.5 or Claude Opus 5 that means `{"type": "disabled"}`, and for Claude Sonnet 5.5 it means `{"type": "between_tools"}`. A second key such as `budget_tokens`, `display` or `block_binding` makes the call fail with a 400 `invalid_request_error`. Deleting the surplus key, so that `type` stands by itself, is what clears that error, whose text ends in "Extra inputs are not permitted".